**Two teams, two ways to sign in**

A media company has an infrastructure group whose members already work under AWS identities every day, and a lone data analyst, Luis, who has never set up federated AWS access and doesn't want to. Both will run Claude Code against the company's AWS-billed workspace.

Claude Code supports two authentication methods for Claude Platform on AWS, the Anthropic-operated Claude API with AWS authentication and Marketplace billing, and the choice depends on how a team manages access.

The infrastructure group uses AWS credentials with SigV4. Claude Code signs requests as an IAM principal, taking credentials from the standard AWS credential chain.

Luis uses a workspace API key, a long-lived key generated in the AWS Console and set as `ANTHROPIC_AWS_API_KEY`. It is useful when someone doesn't want to manage federated AWS credentials. When the key is set, it takes precedence over SigV4.